Allow rules and `extraKnownMarketplaces` entries in a repository's committed `.claude/settings.json` wait for trust. Claude Code applies them only after each person trusts that folder itself; trusting just a parent folder isn't enough. An allow rule lets an action run without asking, and `extraKnownMarketplaces` registers a plugin marketplace. Deny and ask rules have no such condition and apply in every session, whether the folder is trusted or not.